**Worked example: matching requests to MailerLite tool names**

According to its listing in the Claude marketplace, the MailerLite plugin lets a user build email, analyze campaign performance, manage subscribers and more through natural language prompts once Claude is connected with MailerLite. The tagline reads "Turn Claude into your email marketing assistant". This example follows a newsletter editor's requests and pairs each with the tools whose names fit. The pairing rests on names only, since the listing describes no tool individually.

1. **"How many subscribers do I have, and what has this one been doing?"** The fitting names are `get_subscriber_count`, `get_subscriber` and `get_subscriber_activity`. For the full roster there is `list_subscribers`, and for one import, `get_single_import`.
2. **"Add this reader and correct her details."** Here `add_subscriber` and `update_subscriber` fit. Removal has two names, `delete_subscriber` and `forget_subscriber`.
3. **"Start a new group and put her in it."** That points to `create_group`, then `assign_subscriber_to_group`. The reverse is `unassign_subscriber_from_group`. The editor's later questions about groups line up with `list_groups` and `get_group_subscribers`, and changes with `update_group` or `delete_group`.
4. **"Set up a campaign, revise it and schedule it."** Three names follow in order: `create_campaign`, `update_campaign` and `schedule_campaign`.
5. **"Call it off."** The plugin has `cancel_campaign` and, as a separate tool, `delete_campaign`.
6. **"Show my campaigns, then open this one and its subscribers."** The matches are `list_campaigns`, `get_campaign` and `get_campaign_subscribers`.

Steps 1 and 2 use the subscriber and import tools, step 3 uses the group tools, and steps 4 to 6 use the campaign tools.